**Which comes first for EFS: the account team or the terms?**

*I'm putting together a project plan for offering Enterprise Frontier Safeguards on Claude Platform on AWS. I listed "get setup steps from Anthropic" as task one and "accept terms" somewhere later. Is that right?*

Swap them. Setup for Enterprise Frontier Safeguards (EFS) opens with two steps in this order:

1. An admin accepts the terms through the Verification Portal, opened from the Claude Console's Grants or Programs page.
2. Your company asks its Anthropic account team for the remaining setup steps.

Add a dependency after task two: the remaining steps start only once the team confirms that your organization can offer EFS to your customers. Claude Models on Google Cloud (Anthropic managed) follows the same sequence.